**`EnvironmentWorker` owns each store directory's lifecycle**

`EnvironmentWorker`, the SDK worker (Python, TypeScript or Go) for self-hosted Claude Managed Agents environments, manages a memory store's directory from creation to removal. It makes the directory under `/mnt/memory/` when a session that attaches the store begins, and deletes it when the session ends. If anything already exists at that path, the worker refuses the work item. Host setup covers only the parent `/mnt/memory`, never the directories of individual stores.